The food bank where Rosa coordinates volunteers has no official manual for handling donations. It has a few paragraphs from her predecessor, a bullet list taped near the door, some scattered emails and a numbered checklist. She has been putting off a flowchart until she finds a free weekend to rewrite it all neatly.

That cleanup is unnecessary, because a process document does not need perfect formatting for Claude to chart it. Claude identifies decision points, parallel workflows and conditional logic from narrative descriptions, bullet lists, scattered emails or step-by-step instructions. Rosa can upload what exists and ask Claude to map the underlying process structure as a flowchart. If a branch comes out differently from how the food bank really works, she continues the conversation and has Claude revise and refine the process as needed.